**We run several code execution jobs in parallel. Could one job's container read another's files, say as a shared scratch space?**

It can't. Each sandbox used by Claude's code execution tool is fully isolated from other containers, and from the host system as well. Inside a container, file access is limited to the workspace directory.

The word "workspace" also describes a second boundary: containers are scoped to the workspace of the API request, the same way the Files API is scoped. If you want a later request to work with files that an earlier request created, reuse the same container by passing its ID in the top-level `container` request parameter.